**I assumed that adding an AI agent to my team meant having developers build one. Is that the only route?**

No. Claude Academy's collection "Building effective human-agent teams" presents two ways to get started. One is to build a human-agent team with Claude Tag: you check that it has been added to your Slack channel and send it a first message. The other is to build your own multiplayer agent with Claude Managed Agents, a suite of APIs for building production-ready agents in which you define the tools, environments and success criteria. The getting-started guide for Claude Managed Agents is written for developers, so that is the route your assumption describes. The Claude Tag route starts in Slack.